**When the export has no COGS column**

Without a column for COGS (cost of goods sold) in an uploaded sales export, gross margin cannot be worked out, because its formula is `(revenue - COGS) / revenue`. In that case the report is limited to revenue and units and states that margin is unavailable. This condition is written in the Notes of the product profitability sample spec that comes with the report-builder skill in Anthropic's Small Business plugin.